At a small manufacturing firm, Hana maintains the setup notes for engineering workstations, and every command in them runs in the classic Windows Command Prompt. She needs a line that puts the stable build of Claude Code on each PC, with the option of a fixed version for one test machine.

In Windows CMD, the Claude Code native installer is the file `install.cmd`, and the channel or version goes right after its name when it runs. For the stable channel:

```batch
curl -fsSL https://claude.ai/install.cmd -o install.cmd && install.cmd stable && del install.cmd
```

For the test machine, she substitutes a version number:

```batch
curl -fsSL https://claude.ai/install.cmd -o install.cmd && install.cmd 2.1.89 && del install.cmd
```

Each line downloads the script, runs it with the argument, then deletes it. These lines belong in CMD; the error `The token '&&' is not a valid statement separator` means the window is PowerShell.